A platform engineer at a logistics company reaches Claude through Microsoft Foundry and works in Claude Code from the terminal. A colleague mentioned an experimental feature that lets Claude bundle many related actions into one script, and she wants to know whether it works on a cloud provider like hers.

It does. The feature is Code Mode, and Anthropic's claude.com changelog announced on November 23, 2026 that it had become available in Claude Code terminal sessions on four platforms: Amazon Bedrock, Google Cloud's Agent Platform, Microsoft Foundry, and Claude Platform on AWS. Microsoft Foundry is on that list, so she can try it. In Code Mode, Claude combines related tool calls into one piece of JavaScript. The announcement covers terminal sessions and describes the feature as experimental, and it stays off until she turns it on.